Three sites, each with its own required role, are involved in self-service setup: admin.claude.com calls for a parent organization owner, claude.ai for either the primary owner or an organization owner, and the Claude Console for an organization admin. These are the roles for setting up the Compliance API. Claude Enterprise organizations can do that setup themselves, and so can standalone Claude Console organizations, provided that they are eligible.